**Does `third_party` in Inference hooks mean Anthropic vetted the tool's server?**

No. With Inference hooks (Claude Enterprise only), each tool call sent to your AI security server has a `tool_info.type` describing who runs or provides the tool:

- `"platform"`: the Claude API executes it while handling the request.
- `"application"`: Anthropic runs it within the application that issued the request.
- `"third_party"`: it lives on a server Anthropic knows about, for example a connector or an MCP server.
- `"client"`: any remaining tool, typically one run by the application that calls Claude.

The `"third_party"` label means Anthropic is aware of the server, which is different from having vetted it. Note also that `"client"` is the catch-all value, so it usually, but not always, points to the calling application.